**Add plugins** is the button that starts a plugin upload in Claude for Government. It is on the **Plugins** card of the **Config** page in the admin portal. After you click it and drop the file, a preview lists the plugin's name, version and description, plus a **Runs code** marker if the plugin can run code on members' machines. For a skill or a single plugin package, you then pick an install behavior (**Auto-install** or **Members choose**) and click **Add plugin**. The addition is saved at once.